Writing a typed parser for a subtitle-generation service, a developer needs the exact shape of the limits Anthropic reports on a customer. They appear in `enforcement_actions` on a Claude Platform user profile (the record for one end customer). The array holds only open actions and is empty when none exist.

```json
{
  "type": "restriction",
  "id": "enac_011CZkZEq4TnWb7xLfRgPm2v",
  "reason": "fraud_or_abuse",
  "action": null,
  "opened_at": "2026-10-02T19:30:00Z",
  "expires_at": null
}
```

`type` is `restriction` or `ban`, and `id` begins with `enac_`. `reason` says why Anthropic opened the action, and `opened_at` says when. Two fields must accept `null`. `action` describes what the end customer can do to clear it and is always `null`. `expires_at` marks when it ends by itself and is `null` without an end date. The parser should tolerate unfamiliar values, because Anthropic can add them.